`ZOOM_SDK_KEY` and `ZOOM_SDK_SECRET` are two required environment variables in the iOS Meeting SDK reference of the partner-built Zoom plugin (GitHub repository anthropics/knowledge-work-plugins). The key is the SDK signing identity, and the secret is the server-side signing secret. Both values are found in the same place: Zoom Marketplace -> Meeting SDK app -> App Credentials. The reference adds the instruction to keep secrets server-side only.